Server-side fallback is a beta feature of the Claude API that retries a refused request on another model inside one request. A refused request is one that a safety classifier declined. It fits developers who want the API itself to perform the retry. Besides its beta status, it has one limit: only permitted models can be named as the fallback. The alternatives are client-side fallback in the SDK and a retry written by the developer.